Anyone who wants to query a database of proteins from public genomes and metagenomes while working in Claude Code has a setup step to complete elsewhere beforehand. The plugin must be added on claude.ai before it is used in Claude Code. This ordering applies to mgdb, the beta metagenomic database plugin listed in the Claude marketplace.